A museum's marketing coordinator has a free afternoon to test a newly released AI model and no idea where to begin. Anthropic's November 12, 2026 article suggests four tasks to try first with Claude Opus 5.5.

The first is asking for a finished spreadsheet or document rather than an outline; Anthropic says Opus 5.5 gets there in one pass more often than not. The second is having it check a long plan, report, or deck for mistakes and inconsistencies, such as a chart that doesn't match its source data. The third is handing it a research question without a set answer, to be written up as a memo, report, or deck. The fourth is visual work: prototyping an interface, building a website, or illustrating a concept.

Her long exhibition deck would suit the second task.